`PreToolUse` hooks in Claude Code don't run when a file is included through an `@` reference. The inclusion involves no tool call, so there is nothing for the hook to fire on. Anyone who relies on these hooks to control what Claude reads has two remedies: block specific paths with a `Read` deny rule, or stop `@` references from including files by setting `CLAUDE_CODE_DISABLE_FILE_MENTIONS=1` (Claude Code v2.1.299 or later, and ignored in project and local settings).